# CI recipe: install steps and smoke tests for `bedrock-mantle` clients

Pipelines that test services against Claude in Amazon Bedrock (the Messages API on the `bedrock-mantle` endpoint) need Bedrock support installed in each language's job. The packaging differs by SDK.

| Job | Install step |
| --- | --- |
| Python | `pip install -U "anthropic[bedrock]"` |
| TypeScript | `npm install @anthropic-ai/bedrock-sdk` |
| PHP | `composer require anthropic-ai/sdk aws/aws-sdk-php` |
| Ruby | `bundle add anthropic` and `bundle add aws-sdk-core` |
| Rust | `cargo add anthropic --features bedrock` and `cargo add tokio --features macros,rt-multi-thread` |

PHP and Ruby pair the Anthropic SDK with an AWS library, while Rust enables a feature flag. The Java job declares two `com.anthropic` artifacts at version 3.27.0, shown here for Gradle:

```kotlin
implementation("com.anthropic:anthropic-java:3.27.0")
implementation("com.anthropic:anthropic-java-bedrock:3.27.0")
```

A smoke test sends one message and prints the first text block. In Python, the client class comes from `anthropic`:

```python
from anthropic import AnthropicBedrockMantle

client = AnthropicBedrockMantle(aws_region="us-east-1")
message = client.messages.create(
    model="anthropic.claude-opus-5-5",
    max_tokens=1024,
    messages=[{"role": "user", "content": "Hello, Claude"}],
)
print(next(block.text for block in message.content if block.type == "text"))
```

TypeScript has a class of the same name, imported from the Bedrock package, and spells the region option `awsRegion`:

```typescript
import { AnthropicBedrockMantle } from "@anthropic-ai/bedrock-sdk";

const client = new AnthropicBedrockMantle({ awsRegion: "us-east-1" });
const message = await client.messages.create({
  model: "anthropic.claude-opus-5-5",
  max_tokens: 1024,
  messages: [{ role: "user", content: "Hello, Claude" }]
});
const textBlock = message.content.find((block) => block.type === "text");
if (textBlock) {
  console.log(textBlock.text);
}
```

Both tests select a block by its `type` value of `"text"`. Each job runs in an AWS account that has Amazon Bedrock model access enabled for the model.